Mei is a QA engineer chasing a failed GitHub Actions run in which Claude Code was one of the steps. The log tells her too little, and she is about to switch on debug mode for the workflow. Before she does, she should know what else that switch changes.

The Claude Code Base Action (`anthropics/claude-code-base-action`) has an input named `show_full_output`, which shows the full JSON output of the run. Its README marks the input with a warning: the full output may expose secrets. The default value is `'false'`.

That default has an exception. When GitHub Actions debug mode is active, `show_full_output` is enabled automatically. So even though Mei never set the input in her workflow file, turning on debug mode would bring the full JSON output, and the risk of exposed secrets along with it.